**Q: Besides name search, which Spy Brands tools does QuickDesign list for MCP?**

The quickdesign skill's MCP tool table has five more tools for Spy Brands, QuickDesign's competitor ad library. Each has a cost of 0, and each is labelled "(Phase 2)":

- `quickdesign_spy_get_brand` returns a single brand by id.
- `quickdesign_spy_get_brand_ads` lists a brand's ads.
- `quickdesign_spy_best_ads` gives the top performing ads across the library.
- `quickdesign_spy_trending_ads` provides the trending feed.
- `quickdesign_spy_add_brand` registers a new brand on demand.

The name-search tool, `quickdesign_spy_search_brands`, is the one entry in that table without the "(Phase 2)" label.